NetSuite, Google Drive and Microsoft 365 are three connectors that serve finance work in Claude Cowork. NetSuite pulls GL (general ledger) detail, AP (accounts payable) aging and trial balances straight from the system of record. Google Drive reads and writes spreadsheets, generates slides and pulls supporting docs from Drive. Microsoft 365 builds and edits Excel models with working formulas, and it drafts Word memos and PowerPoint decks.